"Step 1: Visual Analysis" is a required step in FORMS.md, the form-filling guide of the research-agent pdf skill in anthropics/claude-agent-sdk-demos, and it applies to PDFs without fillable fields. For each field where text is to be entered, Claude determines two bounding boxes, one for the label and one for the entry area, and they "MUST NOT INTERSECT". The entry box includes only the area where data goes, which is usually immediately to the side of, above or below the label. It has to be tall and wide enough to contain its text.